**Q: Claude Code finished Part 1 of the Ship Your First Managed Agent workshop and stopped, with a bunch of functions still raising errors. That's on purpose, right?**

Yes. The workshop's CLAUDE.md (in anthropics/cwc-workshops) tells Claude Code to do one part per request and then stop, even when the next part's stubs are visible and look easy. The placeholder functions for later parts in `agent.py` must keep raising `NotImplementedError`, because the dashboard uses them to show which parts are on.

Order matters as well. If you ask for Part 3 while an earlier part is still a stub, Claude Code is instructed to do the earlier part first and tell you so. The single exception to the one-part rule is an explicit request for all of it, such as "build everything".